Devi is designing the database table for a support desk that follows calls while they happen and lets supervisors find them again afterward. She needs to know which identifiers to store. The Zoom plugin's Zoom Phone preflight runbook answers this under event/data correlation, and it assigns different identifiers to different moments.

For real-time events, it says to persist `call_id`. For post-call lookup, it says to persist both `call_history_uuid` and `call_element_id`. Devi's design covers both needs, so her table gets all three fields.

The runbook adds one more item: keep idempotency logic for duplicate event deliveries. Idempotency means that handling the same event twice has the same result as handling it once. Since an event can be delivered more than once, Devi writes her handler so that a repeated delivery does not create a second record.